A project coordinator new to software launches is drawing up the plan for getting her company's Zoom app in front of customers and needs the stages in order. The Zoom plugin's Marketplace Publishing & ISV Guide lists six steps for publishing on the Zoom App Marketplace:

1. **Development**: build and test thoroughly.
2. **Submit for Review**: done in the Marketplace portal, at https://marketplace.zoom.us/.
3. **Review Period**: typically 2-4 weeks.
4. **Address Feedback**: fix any issues found.
5. **Approval**: the app goes live.
6. **Maintenance**: monitor, update and support the app.

Her plan therefore needs developer time after submission for the feedback step, and an owner for maintenance once the app is live.